# Forum answer: "Do I need a different model string for Claude Opus 5.6 on each cloud?"

Mostly no. Five of the six platforms that offer Claude Opus 5.6 use the same string, and one has its own.

The exception is Amazon Bedrock (bedrock-runtime), where the ID is `global.anthropic.claude-opus-5-6`. Don't apply that to all of AWS, because Claude Platform on AWS is a separate offering and takes plain `claude-opus-5-6`. A lookup keyed on the word "aws" will be wrong for one of the two.

Google Cloud also has two routes to the model, the Google managed and the Anthropic managed versions of Claude Models on Google Cloud. They agree with each other and with the Claude API, so you send `claude-opus-5-6` to either one.

Microsoft Foundry accepts `claude-opus-5-6` too, but the ID is only half of the setup there. Foundry has a hosting option, and Claude Opus 5.6 requires it to be **Hosted on Anthropic**.

You mentioned that you're still comparing clouds, so look at data retention before you commit. Claude Opus 5.6 requires 30-day data retention, and the only exception is an organization that is eligible to use the model with zero data retention. Anyone on a cloud platform, and anyone already using zero data retention, should read the model-specific data retention requirements first. On the Claude API, a request that falls short of the requirement is rejected with a 400 error, so a correct model ID does not guarantee that the call goes through.